Collectors use a wine-cellar app to chat about their bottles, and the app gives Claude (`claude-opus-5-6`, through the Claude API) a function that counts inventory. A bug report arrives: the function fired for "How many Riojas do I have?" but stayed idle for "What is tannin?", for "Write a toast," and for a repeat of the Rioja question.

Nothing is broken. The requests never set `tool_choice`, so the default applies:

```json
{"type": "auto"}
```

Under `auto`, Claude determines on each turn whether to call a tool or respond directly. It calls one when the request maps to the tool's described capability and the answer isn't already in context. The first Rioja question met both conditions, and the repeat had its answer in the conversation. Tannin is stable knowledge and the toast is a creative task. Claude answers those directly, along with conversational turns.